**Where to declare the class that receives Claude's JSON**

Turning a structured outputs response into a Java object means creating an instance of your class, and the library doing so can manage that for top-level classes and `static` nested classes. It can't for an inner class declared without `static`. The library in question, used by the Claude Java SDK, is Jackson Databind, package `com.fasterxml.jackson.databind`. A top-level declaration satisfies the rule:

```java
public class BookList {
    public List<String> books;
}
```